**Decision guide: wording a request to the Flint plugin**

The Flint plugin, found in the Claude plugin marketplace, lets people build and manage websites by talking to Flint's AI website builder in ordinary language. Since Flint does the design and implementation from whatever the user describes, the wording of the request is the user's main decision. The plugin's listing offers advice that sorts into a few cases.

**When there is a goal but no fixed design.** State the goal and the intent, and leave out technical specifics. The listing recommends this approach for best results and says that "Flint excels when given creative freedom."

**When there are firm constraints.** Name them. Colors and layout preferences are the listing's two examples of specific constraints worth stating when a user has them.

**When there is material to work from.** Code examples or reference materials can also be provided.

**When choosing between conversation and a command.** After authenticating, either route is open. A request can be typed conversationally, as in the listing's example "Publish my site". It can also go straight to the plugin's skill, which is called with `/flint:edit-site`:

```
/flint:edit-site Add a pricing page with three tiers to my site
```

That example names the outcome, a pricing page with three tiers, and says nothing about how to build it.